A business sponsor has a launch meeting on her calendar for a contract-intake agent and expects a long debate over whether it is good enough.

Anthropic's forward deployed engineering (FDE) playbook, published in December 2026, says that by this point the go-live decision (Phase 4, step 11) should be close to mechanical. The reason lies in earlier work. Stakeholder teams agreed to the acceptance criteria, everything the approvers judge the agent on, in Phase 2 ("Discover and design"). Evidence against those criteria was gathered in Phase 3 ("Build, evaluate, and prove it in production"). What remains is for the team to record the go/no-go decision along with the evidence and to finalize sign-off from the business sponsor and any required governance stakeholders. If her team followed those phases, the meeting compares gathered evidence with a bar the approvers already set.